Video, the waiting room, muting on entry, recording and alternative hosts are all configured in one nested part of a Zoom create-meeting request. In the scheduled-meeting example from the Zoom plugin's rest-api skill, `host_video`, `waiting_room` and `mute_upon_entry` are `true`, while `participant_video` and `join_before_host` are `false`. The other options take a number or a string:

```json
"approval_type": 2,
"auto_recording": "cloud",
"alternative_hosts": "alt.host@example.com"
```

All eight keys belong to the object named `settings`.